**Q: Doesn't `adspirer-social-ads-performance` tweak campaigns when it finds weak numbers?**

No, that skill is read-only. In the Adspirer Social Ads plugin for Claude, `adspirer-social-ads-performance` analyzes how Meta and TikTok campaigns are performing through Adspirer without changing them. It covers spend, CPA, ROAS, CTR and pacing, and it compares one period with another. Attribution and tracking checks accompany the analysis. For recommendations and changes you approve, the plugin has a separate skill, `adspirer-social-ads-optimization`, which looks for wasted spend and improves budget pacing.